Tomasz handles IT for a travel company and keeps an inventory of the tools his colleagues use. A marketer has asked to add an advertising plugin to Claude, and Tomasz wants to note what comes with it and which outside address it talks to.

The plugin is Meta Ads by Markifact, which creates, manages and reports on Facebook and Instagram ads in Claude. Its Claude marketplace listing has a part headed "What's included" that names three components. The first is Markifact, which connects to api.markifact.com, so that is the address for his inventory. The second is getting-started, meant for onboarding or guidance on the plugin's workflow. The third is meta-ads, used for working with Meta Ads through Markifact. Tomasz enters all three names and places the address beside the Markifact entry.